**Can I let Claude Tag call any host without listing every domain one by one?**

Yes, with allow-all egress. In Claude Tag, a domain entry lets a host through the network boundary with no credential attached. Allow-all egress is a domain entry of `*` with its ports listed, and it lets any host through on those ports.

It has limits. The requests carry no credential, and only the methods that the entry allows get through. A domain entry allows only read requests until you change its methods. In an Anthropic-hosted environment, only HTTP and HTTPS cross Agent Proxy, the network boundary, at all.